**Deleting and using message batches from Python: which versions**

Deleting a batch of messages through the Anthropic Python SDK became possible on 2025-01-14, when version 0.43.0 added the message batch delete endpoint. Working with batches at all goes back further, to 2024-10-08. On that date version 0.36.0 of the SDK introduced the Message Batches API.